**Q: I'm short on time before my new person starts Monday. If one thing on the hiring-screener onboarding checklist matters most, what is it?**

Confirm that their access works, and do it the day before they start instead of on the morning itself. The onboarding reference of the hiring-screener skill, part of Anthropic's Small Business plugin, calls this "the single highest-value item on the checklist." The things to check are email, keys, the alarm code and the vehicle. The same reference names access that does not work as part of the failure behind almost every bad first day.